"Can't we just allow anyone with our company address?" asks a developer at a furniture-rental startup, where staff log in with Google and deployment jobs run in GitHub Actions.

On a self-hosted Claude Managed Agents server, matching on `email` is unsafe, because a personal account can have a company address. Google and GitHub Actions each use one `issuer_url` for all their customers, so outsiders can obtain tokens for the startup's audience.

In each provider's issuer entry under `auth.issuers`, set `groups_claim`, the claim that the server matches against `roles`, to one whose values only your own callers hold. For GitHub Actions, one such claim is:

```yaml
groups_claim: repository_owner_id
```

Google's tokens have no groups, so its entry uses:

```yaml
groups_claim: sub
```

List each allowed value in quotes as a `group`, without `*` or `?`, delete other `roles` entries, and leave `default_role` unset.